**`subject_token` and `subject_token_type` in the ID-JAG request**

`subject_token` and `subject_token_type` are parameters of the Token Exchange (RFC 8693) request with which a Model Context Protocol (MCP) client obtains an ID-JAG (Identity Assertion JWT Authorization Grant) under Enterprise-Managed Authorization. They carry the Identity Assertion and its type. The Identity Assertion is the OpenID ID Token or SAML assertion that the client saved when the user logged in through the enterprise identity provider. SAML clients have a second option: they can exchange the assertion for a Refresh Token and send that instead.